Searching the Compliance API's Activity Feed for who signed in, or for who was moved between groups, turns up nothing for a linked Claude Console organization with Enterprise Frontier Safeguards while its parent organization keeps the Compliance API off. No record of those events is made during that time, even though the linked organization's own activity is being captured. The reason is ownership: sign-ins and group changes count as activities of the parent organization.